Some MCP tool calls need more time than the usual MCP tool limit allows. In Claude Managed Agents, which is in beta, such a call can remain open for as long as 24 hours without blocking the agent, which is free to work on other things. The result reaches the calling script at the end of the work. A call that the MCP server runs in this manner, in a session with async tools, is called an MCP Task.